**Q: Can you give me a concrete case of a distractor failing the check in Anthropic's k12-check-for-understanding skill?**

The skill, in the anthropics/k12-teacher-skills repository, works one through for Gate B, which tests whether a distractor (an intended wrong choice) is really where a student's error leads. A table has totals 45, 70, 95, 120. Their first differences, the gaps between consecutive totals, are 25, 25, 25, which is constant. A distractor reading "the total paid does not increase by the same amount every time" is false about that table. A student applying the additive test reads constant differences and picks a different choice. The skill's point is about method: "Writing the differences down surfaces this; reading the distractor and nodding does not."